Opening an object in his company's cloud bucket, the developer of a recipe-planning chatbot expects to see a conversation and gets unreadable content. The bucket belongs to his team, so he assumes a permissions problem or a corrupted file.

An unreadable object can be normal under Enterprise Frontier Safeguards (EFS), a beta offering on Claude Platform. EFS writes Sealed Safety Data to storage that you own. Sealed Safety Data consists of prompts, responses, and model reasoning, encrypted in Anthropic's format, and your team can't read it even in your own bucket.

The readable form has a different name. A Transcript is a readable copy of a prompt and response, made for your team to read. Anthropic sends Transcripts to the Case bucket, selected under **Safety Case and Transcript storage**. The developer should look for a Transcript when he needs the text, and leave the sealed objects as they are.